A release manager at a game studio hears that an AI will be commenting on every change, and asks whether it could also sign off on merges so that nobody on the team has to. With Code Review in Claude Code, the answer is no. Code Review does not approve pull requests (PRs), the proposed changes awaiting review; Anthropic states that approval is "still a human call." What the tool does is send agents to find, verify and rank bugs and post the findings on the PR. Anthropic says this closes the gap so that reviewers can actually cover what is shipping. The studio's workflow therefore keeps a person deciding on each approval, with Code Review's comments available to that person.